Why would Claude's reply contain no thinking when the request enabled it and nothing failed? On the Claude API, that combination points to what was sent back rather than to the budget. With extended thinking (thinking type `"enabled"` and `budget_tokens`, deprecated, for earlier models like `claude-sonnet-4-6`), a request is served with thinking off if the in-progress assistant turn begins with anything other than a thinking block. The remedy is to return the complete assistant turn, led by its thinking block, instead of a trimmed copy.